Keeping Claude limited to data that a user's account already allows is the stated result of signing in through OAuth 2.0 with PKCE (Proof Key for Code Exchange). Alongside that sign-in, the user approves read access and write access as two separate scopes at connection time, and each request is scoped to the account and checked against its capabilities just as in the Trussi app. These are claims from the Claude marketplace listing for Trussi AI, the plugin that links the Trussi roofing CRM to Claude.